A quiz writer asks a research agent for details on the top ten items in a ranking. Every detail comes back cited, yet one item does not belong on the list. A verification standard in an agent's prompt covers only what is written into it. The Claude Cookbook authors hit this with the orchestrator pattern in Claude Managed Agents (beta API), in which a frontier planner delegates to cheap workers. On one run, made before the notebook moved to the `multiagent_20261001` type, both the team and the solo agent verified all twenty facts against nps.gov but built their list of parks from model memory. Kings Canyon (#12 by area) landed in the #10 slot that belongs to Great Smoky Mountains. When the premise or question decomposition matters, spend one more delegation on having a worker verify it.